`traces.endpoint_url` on a Claude API telemetry destination (beta) holds the full URL of a collector's traces endpoint, for collectors that take traces somewhere other than `/v1/traces`. The API posts to this URL exactly as written and appends nothing. It obeys the same rules as the destination's base `endpoint_url`, including the 2,048-character limit, except that any path is allowed. Its scheme, host and port must match those of `endpoint_url`.

```json
{
  "endpoint_url": "https://gateway.example.com",
  "workspaces": {"type": "all"},
  "traces": {"endpoint_url": "https://gateway.example.com/ingest/spans"}
}
```